`left_mouse_down` is a browser toolset action in the Claude beta Messages API that presses the left mouse button at a viewport coordinate and holds it. Its input type, `BetaBrowserLeftMouseDownInput`, takes the position in a `target` field of type `BetaBrowserCoordinateTarget`, a point given in viewport pixels. Pairing it with `left_mouse_up`, which releases the button, performs a custom drag.

```json
{
  "target": { "type": "coordinate", "x": 200, "y": 150 }
}
```